**Decision guide: how much work does sessionless MCP require of your server?**

SEP-2567 (created 2026-03-11) removes sessions and the `Mcp-Session-Id` header from the Model Context Protocol (MCP), and it states openly that this is a breaking change. To size the impact, it cites an automated survey of 1000 randomly sampled open source MCP server repositories, each classified by LLM analysis. Find the description that matches your server.

**Your application code never refers to the MCP session ID.** This was true of 90.0% of the sample. No migration is needed.

**You keep a `Map<sessionId, Transport>` for routing.** This TypeScript SDK boilerplate appeared in 3.5% of repositories. A sessionless SDK transport removes it.

**You set `sessionIdGenerator` during transport setup and never read the ID.** The survey found this in 2.8%. Delete that one constructor option.

The remaining three groups use the session ID for application semantics.

**You store application state under the session ID.** These servers made up 2.5%. Move the state to explicit handles, meaning identifiers such as `basket_id` that a tool returns and the model passes to later calls, or key it on the auth principal.

**You bind authentication to the session**, for example through JWT claims or a PKCE verifier keyed on it. This covered 0.5%. Replace the session key with a server-generated nonce or with the token subject.

**You run a proxy or gateway that uses the session ID for sticky routing.** The share was 0.7%. A mechanical edit will not be enough here, and the routing needs a designed replacement. Gateways that spawn one upstream per session are the hardest-hit category of all.